Before the first cURL call to the Claude API, the key needs a place to live in the shell and a way to travel with the request. It is stored by exporting an environment variable:

```bash
export ANTHROPIC_API_KEY="your-api-key"
```

Each request then passes it along through a cURL `-H` option, where the shell substitutes the stored value:

```bash
-H "x-api-key: $ANTHROPIC_API_KEY"
```

So the variable to remember is `ANTHROPIC_API_KEY`, and the HTTP header that the Claude API receives the key in is `x-api-key`.